A two-person design studio ships five Claude Code slash commands in one plugin. Each was written by whoever had time, so users can't tell they belong together or where to ask for help.

Consistent branding is the recommendation in the marketplace-considerations reference of the plugin-dev plugin's command-development skill, where it counts as part of professional polish. The template opens with a titled header and a line naming the plugin suite. It closes with a "Need Help?" footer listing documentation, support and community contacts, followed by a "Powered by" line with the plugin name and version:

```markdown
# ✨ Command Name

Part of the [Plugin Name] suite

[Command functionality...]

---

**Need Help?**
- Documentation: https://docs.example.com
- Support: support@example.com
- Community: https://community.example.com

Powered by Plugin Name v2.1.0
```

The studio would fill in its own names, addresses and version number, and repeat the same frame in all five commands.